# Log reference: matching Claude Tag API messages to their codes

Some logs keep an error's message and drop its code. This reference maps five messages from the Claude Tag API (beta, Claude Enterprise organizations only) back to their codes. Braces mark a part that varies.

```text
changes through the Claude Tag API are not enabled for this organization
```
Code `claude_tag_writes_not_enabled`, status `403`. The organization is limited to reading through this API. Ask the Anthropic account team what it can change.

```text
adding {repositories, Plugins, credentials, or domains} through the Claude Tag API is not enabled for this organization
```
Code `remote_sessions_not_enabled`, status `403`. Running Claude's sessions in the cloud isn't enabled, which rules out adding repositories or plugins and adding or updating credentials or domain entries. The account team is the contact.

```text
this organization's compliance configuration does not let Claude Tag store anything new
```
Code `compliance_configuration_restricted`, status `403`. Either a restricted configuration such as zero data retention blocks every `POST`, even one that only clears a value, or a customer-managed encryption key leads the API to refuse some requests. Both go to the account team.

```text
Bundle Credentials are not enabled for this organization; an organization owner can delete the credential in claude.ai
```
Code `claude_tag_credentials_not_enabled`, status `403`. A credential deletion failed because the organization can't use the credential endpoints. An organization owner deletes it in claude.ai.

```text
settings.environment_id: names a restricted runner pool, which an organization owner chooses in claude.ai
```
Code `runner_pool_restricted`, status `400`. The code covers moving a channel or workspace onto a restricted runner pool or off one, and an organization owner makes either change in claude.ai.